**Why `size`, `mono`, or `tabular` changes nothing in a mod's text**

If a Claude Code mod (a plugin that draws element trees from a `ui.render` hook) sets `size`, `mono`, or `tabular` and the text looks unchanged, check which app is drawing it. Neither the terminal nor the VS Code extension applies those three props on a `Text` element. VS Code skips one more, `hover`, so its full list for `Text` has four entries. An ignored prop in the extension results in the element appearing as though the prop were absent.